One of the agents in Fatima's Claude Code plugin, `my-plugin`, looks wrong after a hurried edit. Its custom name is gone, and in place of the description she wrote it reads `Agent from my-plugin plugin`.

That generic description is the sign of frontmatter that doesn't parse. Frontmatter is the settings block between `---` lines at the top of an agent's Markdown file. When Claude Code can't parse it, the plugin agent can still load, but every field is ignored. The agent is named after its file and gets the stock description, and settings such as `model` or `tools` don't apply either.

To find the affected files, Fatima runs the validator in her shell from the plugin directory:

```bash
claude plugin validate .
```

Once she has repaired the frontmatter, she runs `/reload-plugins` in the session, or starts a new one, so that Claude Code loads the corrected agent.